Unreal Engine Skills is a plugin for Claude Code that appears in the plugin marketplace on claude.com. It lets a user control Unreal Editor directly from Claude Code, and it makes that connection through the Model Context Protocol (MCP). According to its marketplace listing, the editor work it supports, such as spawning actors or editing blueprints, can be done without leaving the terminal.